**I was handed a gateway config for Claude Code with `CLAUDE_CODE_SKIP_BEDROCK_AUTH=1` in it. Skipping auth sounds like the requests go out with no credentials at all. Is that what it means?**

No. When Claude Code goes through an LLM gateway (your organization's proxy in front of the model provider), the gateway is the party holding the cloud provider's credentials. The skip-auth variable only stops Claude Code from signing each request with those cloud credentials itself.

Three gateway setups include such a variable: Amazon Bedrock uses `CLAUDE_CODE_SKIP_BEDROCK_AUTH=1`, Google Cloud's Agent Platform uses `CLAUDE_CODE_SKIP_VERTEX_AUTH=1`, and Claude Platform on AWS uses `CLAUDE_CODE_SKIP_ANTHROPIC_AWS_AUTH=1`. Should the gateway want its own token as well, you supply it separately, for example in `ANTHROPIC_AUTH_TOKEN`, and leave the skip-auth variable in place.